A communications specialist wants Claude to rename two hundred photos and tidy their captions file. He assumes Claude works on a copy and that he will get an export to review, so he points it at his only version of the folder.

That assumption is wrong for Cowork in Claude Desktop on Claude for Government. When a user attaches a local folder to a Cowork session, the entire folder is made available to that session's sandbox (a local virtual machine) as a filesystem mount. Changes Claude makes are written directly to the folder on disk.

This has two practical results for him. The renamed photos appear in the real folder, so there is nothing to export afterward. And everything in the attached folder is available to the session, including files unrelated to the task. If he wants the originals untouched, he duplicates the folder first and attaches the duplicate.